**Telling tool errors from request errors on a Claude directory connector**

An author whose published remote MCP server is failing calls from Claude may want to know whether tools are returning errors or requests are failing, and whether the trouble is recent. The developer portal at claude.ai/directory/manage puts tool and request error rates next to HTTP 4xx rates, HTTP 5xx rates, total calls, the overall error rate, and the top error types, each over 1-day, 7-day, and 30-day windows. That view is the error breakdown table. As a beta metric it updates daily, may be up to 24 hours behind, and drops windows that have under 5 calls.